Priya coordinates events for a trade association. A long thread about the spring conference has collected venue quotes, speaker names and two attached spreadsheets, and she has been copying pieces into a separate chat window to get a summary. Claude Tag, which puts Claude in a team's workspace channels and threads, removes that step. Priya tags Claude in the thread itself and says what she wants: "@Claude compare the venue quotes in this thread." Claude reads what it needs from the messages and files in that channel, along with any tools the team has connected, does the task and posts the result in the same thread. It tags Priya back, so she stays in the conversation. She can read what Claude sent, reply with a change, or hand the thread to a colleague who handles contracts. Most Claude Tag tasks begin this way.